**Worked example: an audio file and a video file in Voice Cleaner**

Suppose a user keeps two recordings in a MegaScenes library. One is an audio file of an interview with traffic audible behind the voices. The other is a video of a talk in which a fan hums under the speaker. Both fit the job described for Voice Cleaner, a plugin in the Claude marketplace whose listing says that it removes background noise from the speech in an audio or video file.

**The interview (audio).** Voice Cleaner takes the file from the user's MegaScenes library and removes the background noise from the speech. It then saves the cleaned copy back to that library, which is where the user finds the result.

**The talk (video).** The start and the end are the same: the file comes out of the MegaScenes library, and the cleaned copy goes back into it. What differs is that a video also has a picture. The plugin's listing states that the picture stays exactly the same and that the sound track, the audio part of the video, is the only thing replaced. Every image of the speaker in the cleaned copy matches the original recording.

| | Audio file | Video file |
|---|---|---|
| Taken from | MegaScenes library | MegaScenes library |
| Work done | Background noise removed from speech | Background noise removed from speech |
| Picture | None to change | Stays exactly the same |
| Cleaned copy saved to | MegaScenes library | MegaScenes library |

A user who also wanted the talk's picture altered would not get that from Voice Cleaner, since the plugin replaces only a video's sound track.